**Q: Our alts platform holds a few private fund positions for one of my households. How much of that appears in the prep doc from `/pre-meeting`?**

One line. In Anthropic's Claude for Financial Advisors plugin, the `/pre-meeting` skill runs a lightweight held-away alts check against connected alternative investment platforms such as CAIS or iCapital. When that check finds positions, the line is cited to the platform and carries three things: the number of positions, the platform's own total with its as-of dates where the platform gave one, and upcoming capital calls as the read returned them. The skill forbids Claude from summing the platform's rows into a total of its own. Lockups and performance stay off the line, which points to `/alts-brief` for that detail.